**Decision guide: does Video Creation Skills fit the job?**

A few questions help in judging whether Video Creation Skills, a plugin found in the Claude plugin marketplace on claude.com, matches a video project.

*Is the video one of the listed types?* The plugin makes concept explainers, product demos, tutorials, launch clips and 9:16 reels. A team that wants to explain an idea, show a product, teach a procedure, announce a launch or publish a vertical reel will find its format among those five.

*Should the video be spoken, captioned and on brand?* Claude is the maker of these videos, and they come branded and narrated. Their captions are word-synced, which means they follow the narration word by word.

*Is there money for narration?* None is needed for the default voice, which is local and free. Paid voices are the alternative, and the plugin holds off on them until the user has approved the cost. The spending decision on voices therefore rests with the user.

*How is quality checked?* According to the plugin's marketplace listing, every video is reviewed against automated quality gates. That review is the listing's own claim, and it covers all videos that the plugin makes, whichever of the five types they belong to.

*What file format is needed?* The listing says that the plugin exports MP4s. A project that calls for MP4 delivery matches that output.